Each dental practice that signs up to a scheduling product gets its own Claude assistant, named after the practice and set up automatically during onboarding. No person is around to edit a configuration file at that moment, so the PHP application has to do the provisioning.

This is the case for in-code creation in Claude Managed Agents. Anthropic's recommended route is version-controlled files synced with `ant apply`, and calling `$client->beta->agents->create` or `$client->beta->environments->create` from PHP is the option for when provisioning must be programmatic.

```php
// Onboarding step, run once per practice
$agent = $client->beta->agents->create(
    name: $practiceName,
    model: 'claude-opus-5-6',
    system: 'You help staff manage appointments.',
);
// store $agent->id with the practice record
```

Placement matters in production. An agent (the saved model, prompt and tool configuration) persists, so the create call belongs in setup code. Request handlers only start sessions, the individual runs, using the stored ID.